**Q: So I noticed that sessions in the Claude API beta can have threads. I'd like to see which ones a session has, open one up, and maybe archive it afterwards. Which calls do that?**

Threads are nested under their session, so every path begins with `/v1/sessions/{session_id}/threads`. Three endpoints cover what you describe:

```http
GET  /v1/sessions/{session_id}/threads                       # List Session Threads
GET  /v1/sessions/{session_id}/threads/{thread_id}           # Get Session Thread
POST /v1/sessions/{session_id}/threads/{thread_id}/archive   # Archive Session Thread
```

Listing needs only the session's ID. Getting a single thread adds that thread's ID as `{thread_id}`, and archiving it switches the method to `POST` and appends `/archive` to the thread's path.